Three questions show whether a vault `environment_variable` credential will fail an agent in a Claude Managed Agents cloud environment. Does the client inspect the key's format on the machine and refuse anything that doesn't match? Must the secret stay inside your own infrastructure? Does the call depend on host-side binaries? The credential works by giving the shell a placeholder and substituting the secret at egress, so a yes to any question rules it out. The pattern to use then is a host-side custom tool, where your process makes the authenticated call.